**Question:** Hi! We were recently approved to offer Enterprise Frontier Safeguards, and I'd love to set up webhooks for status changes. Do I need to file an access request first, and what's the event called?

**Answer:** An organization approved to offer Enterprise Frontier Safeguards (EFS) usually doesn't need to request access to organization webhooks. They are available only on Claude Platform.

In the Claude Console, subscribe an organization webhook endpoint to **Program status updated**. With the API, list the event name in `enabled_events`:

```json
"enabled_events": ["user_profile.program_status_updated"]
```

The field is `enabledEvents` in Java and PHP, and `EnabledEvents` in C# and Go. You'll then get an event when a customer's EFS status might have changed. These events don't cover every change, so keep your scheduled status checks too.